# One cURL request, translated line by line

Here is a week of daily usage per user or service account, written for the beta Usage and Cost Analytics API by a Claude Console organization leaving the legacy Usage and Cost API:

```bash
curl --globoff "https://api.anthropic.com/v1/organizations/analytics/usage?\
starting_at=2026-09-01T00:00:00Z&\
ending_at=2026-09-08T00:00:00Z&\
group_by[]=actor&\
group_by[]=workspace_id&\
time_bucket_width=1d" \
  -H "anthropic-version: 2026-10-21" \
  -H "anthropic-beta: analytics-usage-cost-2026-08-24" \
  -H "x-api-key: $ANTHROPIC_API_KEY"
```

**Unchanged from the legacy call:** the credential, `anthropic-version`, the names `starting_at` and `ending_at`, and the `[]` suffix. Pagination, token and cost field names in the response are also the same.

**The `anthropic-beta` line** is new and belongs on every request to either endpoint.

**`time_bucket_width=1d`** was `bucket_width`, which fell back to `1d` when omitted. No fallback exists now, so deleting this line gives totals for the whole week. Usage still offers `1m`, `1h` and `1d`, and the cost endpoint takes `1m` and `1h` buckets plus every filter.

**`group_by[]=actor`** stands in for `group_by[]=account_id` and `group_by[]=service_account_id`; `actor_type` is the other available grouping. Read identities from `actor.user_id` or `actor.service_account_id`. To filter, put the tagged IDs formerly sent in `account_ids[]` or `service_account_ids[]` into `actor_ids[]`. A context window filter gains a plural: `context_windows[]`.

**`group_by[]=workspace_id`** now shows the default workspace under its real ID, where the legacy report had `null`. Two other values moved the opposite way: usage with no inference geo or no service tier reports `null`, replacing `"not_available"` and `"standard"`. Filtering with `inference_geos[]=not_available` still finds the rows without a geo.